**Moving Claude Desktop on 3P from Vertex to Bedrock. Can I keep `claude-sonnet-5` in `inferenceModels` as it is?**

No, change it. `inferenceModels`, the key that lists the models in the picker, needs the exact ID your provider uses, and the form differs by provider:

* **Vertex:** the publisher ID, such as `claude-sonnet-5`.
* **Bedrock:** the inference-profile ID, such as `us.anthropic.claude-sonnet-5`.
* **Foundry:** your deployment name.
* **Gateway:** the ID returned by the gateway's `/v1/models` endpoint.

For your move, replace the Vertex publisher ID with the Bedrock inference-profile ID. The rule holds whether an entry is a plain string or an object with a `name` attribute.